# Questions and Answers on File Lifetime in the Claude Files API

The Files API keeps uploads so that Messages API requests can refer to them by ID. The answers below use the TypeScript SDK's `client.files` with no beta header.

**What ends a file's life?**
One of two events: the file is deleted, or it reaches an expiry that was optionally set for it. Otherwise it persists.

**Where is the expiry set, and which values are accepted?**
It is the `expires_in_seconds` parameter of `client.files.upload`. The value is a whole number of seconds, at least 3,600 (1 hour) and at most 7,776,000 (90 days). For one day, pass `expires_in_seconds: 86400`.

**When does the clock start?**
At the upload.

**Can the deadline be extended or shortened afterward?**
No. Once the file is uploaded, its expiry can't be changed.

**How can code tell whether a file will expire?**
The file object has an `expires_at` field, and `null` there means no expiry. The exception is a request that still sends the old beta header `files-api-2025-04-14`, which receives `expires_at` only for files that have an expiry.

**What happens when a message points at an expired file?**
The Messages API request fails. An application that saves file IDs for later use can save `expires_at` beside each ID.

**Does expiry guarantee that the data has been deleted?**
It does not. Expiry isn't a guaranteed-deletion control, and anyone who plans to rely on it for data handling should first read the File expiration topic in Claude Platform's Files documentation.